A market research tool shows customers a cost preview before running an analysis agent. The developer estimates input size by dividing character counts by a rough constant, then adds a per-model number for tool overhead. The method stalls on Claude Fable 5.2, which has no published token count for the tool use system prompt, the prompt that the API adds automatically when `tools` is used.

Token counting on the Claude API replaces this workaround. It estimates the input tokens of a request with its tools included, and it also works for models that lack a published tool use system prompt count.

The developer counts the request, tools and all, and prices the result at the model's rate, which for Claude Fable 5.2 is $8 per million base input tokens. The figure is an estimate of input only, so the preview needs a separate allowance for output tokens.